A developer at a seed supplier is adding a "who am I" tool so that agents can see how they are connected. His draft returns the whole incoming request, credentials included, and the tool's help text shows a real credential as a sample.

Both parts have to go. The tool runs on an MCP server, the server that agents call to use tools, and those credentials are access tokens issued through workload authorization grants. A grant is a JWT that a self-hosted Claude Managed Agents deployment signs and trades for an access token at an OAuth authorization server.

An MCP server in this setup keeps tokens out of two places: tool results and tool descriptions. The developer strips the token from what the tool returns and removes the sample from the description. The server still reads the token itself, verifying or introspecting it before acting on a request.